**`PermissionDeniedError` and `PermissionDeniedException`**

`PermissionDeniedError` (Anthropic Python, TypeScript and Ruby SDKs) and `PermissionDeniedException` (Java and PHP SDKs) both stand for HTTP 403 from the Claude API. That status means the action is not allowed for the credential in use, and retrying does not help. The C# SDK is the only one of the six that drops the words "permission denied"; its class for a 403 is `AnthropicForbiddenException`.